**List Files on Google Cloud (Anthropic managed)**

The Claude API's List Files endpoint, which returns file metadata, is reached on Google Cloud (Anthropic managed) through the host `claude.googleapis.com`. The URL path names the Google Cloud project, the location `global` and the workspace, and it ends in `/invoke/v1/files`. Authentication uses a bearer token printed by `gcloud auth application-default print-access-token`.

```bash
curl https://claude.googleapis.com/v1/projects/$ANTHROPIC_GOOGLE_CLOUD_PROJECT/locations/global/workspaces/$ANTHROPIC_GOOGLE_CLOUD_WORKSPACE_ID/invoke/v1/files \
    -H 'anthropic-version: 2026-10-21' \
    -H "Authorization: Bearer $(gcloud auth application-default print-access-token)"
```